`deployments/<name>.md` defines a scheduled Claude Managed Agents deployment (beta) for the `ant` CLI's `ant apply` command. It names its agent and environment by path, except that a reused environment is named by its `env_...` ID. The frontmatter carries `schedule`, `async_tools` and the rest of the create body. The Markdown body becomes the kickoff that starts the work, delivered as a `user.message` event. For an Outcome kickoff, `initial_events` goes in the frontmatter and the body stays empty; the file must not use both.